# Too Many Approvals, Empty Approvals and Shared Senders: A Comparison

A gate is a point at which a skill pauses for the business owner's approval. The gotchas.md file of the build-agent skill, part of Anthropic's Small Business plugin, describes three ways that control over a skill's actions goes wrong.

| Failure | What it looks like | Why it hurts | The fix |
|---|---|---|---|
| Gating every step | Approval before pulling the file, matching, flagging, drafting and each email | A skill that asks nine times is slower than doing the task manually, so the owner stops running it | Gate the sends and ambiguous judgment calls only |
| A vague gate | "I've prepared the emails. Ready to proceed?" | The owner approves something invisible, and the first time it goes wrong every gate in the plugin loses credibility | State the count, recipients, amounts and sending account |
| A shared skill that sends | "Shared with your team." | It emails customers while run by someone who didn't build it and doesn't know its assumptions | Disclose how it behaves and recommend draft-only |

The first two fixes meet in a single prompt. Reading, matching, computing and drafting run freely, and then the skill asks once, at the consequential moment:

```
6 chase emails, one per carrier, USD 2,340 in discrepancies, from your address.
Send them?
```

The file's reasoning is that consent needs to be informed to be worth anything.

The third failure, which the file calls a genuine hazard, arises because the owner doing the sharing is not thinking about the risk. In the good example, Claude tells the owner that the skill sends email from whoever runs it and assumes the USD 50 skip rule the owner set. It then recommends draft-only for Teri and Marcus, so that they review and send, and closes with "Your call."